The comps analysis with public/private peers Skill, one of the Claude for Financial Services Skills (research preview, waitlist access), compares a target company with selected peers using public and private company data. It generates peer benchmarking tables with valuation multiples and operating metrics that auto-refresh with live data. Its outputs are an Excel spreadsheet of peer financial data and valuation multiples, plus a written analysis documenting the peer selection rationale and key insights. Suggested data sources are FactSet, CapIQ, or Daloopa for public company fundamentals, and PitchBook for private company fundamentals and M&A transactions data.